**Blocking web fetches in Claude Code: remove the tool or refuse each call**

Two outcomes are available when denying all fetches. In one, the fetch tool disappears while sandboxed commands keep whatever host access they had; you get this by listing plain `WebFetch` under `deny`. In the other, the tool stays, every fetch is refused, and sandboxed commands lose access to all hosts. That broader block comes from the wildcard domain rule, which matches fetches in Claude Code v2.1.172 or later:

```json
{
  "permissions": {
    "deny": ["WebFetch(domain:*)"]
  }
}
```